An IT administrator at a furniture maker keeps an inventory of the tools that staff add to Claude. A product designer has asked to install a memory plugin, and the administrator has one blank left on his sheet: which outside address does it link to?

The plugin is CoSens, and its Claude marketplace listing answers the question under "What's included". CoSens comes with one connector, the component that links the plugin to a service. The connector is named Cosens, and it connects to `rsi.cosens.ai`. That address is what he enters in the inventory. The listing describes the plugin as a whole as "CoSens Memory and RSI", used to recall and save durable context, upload documents, and reuse Recipes learned from completed work.